Several file searches that only read data could safely overlap, yet a Claude API agent that issues them as bash commands sees them queued in sequence. The harness handling those calls has no way to know whether a command string is a `grep`, which is safe in parallel, or a `git push`, which is not. The fix is a scheduling one: expose `glob` and `grep` as dedicated tools and mark them parallel-safe.